**We request the camera in `_meta.ui.permissions`. Will it keep working if we embed our website in the same MCP App?**

Not in that view. Once Claude allows an origin for a view (one rendered instance of your app's UI), the view can't use the camera, microphone, location or clipboard write, and neither can the sites it embeds. Requesting them in `_meta.ui.permissions` doesn't change that.

Moving the camera to a separate view isn't a dependable fix, because you should plan for other views to lose these features too, including views that embed nothing. For a directory connector, one listed in the Connectors Directory, plan for its other views to lose them when the listing allows an origin. For a custom connector, added by URL, plan for every view to lose them.